**Meeting Conditional Access policies in Claude Desktop Workforce Identity sign-in**

Conditional Access device and token-protection policies can be satisfied when Claude Desktop on 3P signs users in through the operating system's Entra broker: Company Portal on macOS, Web Account Manager on Windows. This route does not work on Linux, and it works only with Microsoft Entra ID. Inside `inferenceVertexWorkforceOidc`, set `issuer` to `https://login.microsoftonline.com/{tenant-id}/v2.0`. To turn the route on for Google Cloud's Agent Platform (formerly Vertex AI), give `inferenceVertexWorkforceAuthFlow` the value `broker`, available in version 1.25927.0 and later.